**Seeing what is using up your limits**

Jamal builds a side project in the evenings and keeps reaching his Claude Code limits sooner than he expects. He has several add-ons installed and had started disabling them one at a time to find the expensive one.

The `/usage` command shows this directly. Claude Code 2.1.149 (May 22, 2026) gave it a per-category breakdown of what drives limits usage, covering skills, subagents, plugins and the cost of each MCP (Model Context Protocol) server.

```
/usage
```

Jamal can run it in a session and compare the categories, including one MCP server against another, before deciding what to turn off. Version 2.1.152 (May 27, 2026) extended the breakdown to include large session files.